Work done with Claude inside a Google spreadsheet, document or slide deck is retrieved from the Compliance API's local session endpoints, which serve Claude Enterprise organizations and cover these add-ins in beta. Do not assign a record to Google or Microsoft when its `product_surface` product identifier is only `office_agents`, because Claude for Microsoft 365 and the Google add-ins can both yield it. The values that name a Google app are `office_agents/google_sheets`, `office_agents/google_docs` and `office_agents/google_slides`.